Offering an advisor a next step that later proves impossible is what one rule for estate briefs is written to prevent. Suppose the run never reached a CRM: creating follow-up tasks there is then left out of the suggestions from the start. The same goes for an estate document that the estate platform did not return, since there is nothing in it to explore. The rule, worded "Only offer what this run can actually deliver," governs the go-deeper directions in the estate-and-tax-brief skill of Claude for Financial Advisors, Anthropic's plugin.